# Choosing between Claude Managed Agents and a Messages API agent by data eligibility

An agent on Claude Platform can run on Claude Managed Agents or be assembled from Messages API calls and tools. The two routes have different ratings for zero data retention (ZDR, covering Legacy ZDR and the beta Enterprise Frontier Safeguards arrangement, EFS ZDR) and for HIPAA readiness.

**Claude Managed Agents** (`/v1/agents`, `/v1/sessions`, `/v1/environments`)
- It is not eligible for HIPAA readiness.
- It is not eligible for ZDR, except for self-hosted Managed Agents under Legacy ZDR.
- These ratings apply to every sub-feature.
- Sessions are stateful resources, and a transcript persists until you delete it.
- Under EFS ZDR, or with Anthropic Human Review off, Anthropic's Claude Managed Agents service runs sessions only in some workspaces.

**A Messages API agent** can be built from parts that qualify for both kinds of ZDR and for HIPAA readiness:

| Need | Feature |
| --- | --- |
| Model calls | Standard `/v1/messages` requests |
| Large inputs | 1M token context window |
| Streamed tool use | Fine-grained tool streaming |
| Shell commands | `bash` tool, run client-side in your environment |
| File edits | `text_editor` tool, run client-side in your environment |
| Saved notes | `memory` tool, with client-side storage whose retention you control |

**One substitution to avoid** when either arrangement must cover the data is the `code_execution` tool. It is eligible for neither ZDR nor HIPAA readiness, and its container data is retained for up to 30 days.

**Result.** For HIPAA or EFS ZDR coverage, build on the eligible Messages API features. Under Legacy ZDR, self-hosted Managed Agents is also an option.